**Does bundling tool calls in one script reduce rate limit usage?**

Checking 50 endpoints from one script on the Claude API, with one tool call per endpoint, registers as 50 separate calls against rate limits. Running them inside a single code execution does not merge them into one, and the limits that apply are those that govern regular tool calls. This counting applies to programmatic tool calling, the feature in which Claude's code calls a developer's tools from the code execution container. It depends on the code execution tool at `code_execution_20260120` or a later version.